JWT-SVID is the name of the identity token that a workload trades for Claude API access when it uses Idira. SVID expands to SPIFFE Verifiable Identity Document, and the JWT prefix means that it is a JSON Web Token. The token is short-lived and carries the workload's SPIFFE ID. It comes from Secure Workload Access (SWA), which is how Secrets Manager from Idira (formerly CyberArk) implements SPIFFE.